A freelance developer, Tunde, has two jobs for the same hotel-chain client. The first tool only checks whether a customer interaction's recording is running and pulls the survey attached to that interaction. The second has to begin interactions, edit them and control their recording. He wonders whether one permission serves both tools.

Zoom splits this work across two classic OAuth scopes, which are named permissions that each map to certain APIs. According to the Zoom plugin's classic scopes reference in anthropics/knowledge-work-plugins, `contact_center_engagement:read:admin` ("View all contact center engagement information") covers Poll an engagement recording's status and Get an engagement's survey. Its counterpart, `contact_center_engagement:write:admin` ("Manage all contact center engagement information"), covers Control an engagement's recording, Update an engagement and Start an engagement. Tunde's first tool requests the read scope, and his second requests the write scope.